**When does the advisor run if my own function was requested in the same turn?**

*The response has a `tool_use` block for my test runner, plus an advisor `server_tool_use` block with nothing after it. Should I hold my result until advice appears?*

Don't wait, because your next request is what triggers the advice. In the Claude Messages API, when the executor model calls a client tool and the advisor tool (beta) in one turn, the response ends with `stop_reason: "tool_use"` and the advisor call stays pending. Run your tests and send the `tool_result` blocks as you normally would. The pending advisor call then executes at the start of that request. Keep the advisor tool in `tools`, along with the `advisor-tool-2026-03-01` header, since a pending call needs its tool definition to run.